When Anthropic is to write inference data to a bucket in a user's own cloud account, Terraform can describe both the bucket and its link to a workspace. The Anthropic Terraform provider models the bucket as `anthropic_beta_external_storage`, and the attachment is made with `inference_data_privacy` on `anthropic_beta_workspace`. Release 0.2.0 (2026-12-15) introduced the pair, giving each type a single-object data source and a list data source.